Before renewing seats, a university lab administrator has been keeping a hand-built spreadsheet of which researchers still touch Claude Desktop, updating it by asking around. The lab runs a third-party (Desktop 3P) deployment with usage reporting turned on.

The **Team** table on the **Desktop usage** page in the Enterprise Admin Console replaces that spreadsheet. She picks a period at the top of the page, and the table gives one row to each member who either reported usage or downloaded the organization's settings in Claude Code during that period. Each row lists the member's name, email, sessions, tokens, last active day, and last settings download. A researcher can therefore appear because Claude Code in a terminal fetched the settings, even without Claude Desktop activity in that period.